**Why the recipient is researched before any C&D is drafted**

Sending a cease-and-desist (C&D) letter exposes the sender to a declaratory-judgment action, fee-shifting and bad-faith claims, and according to Anthropic's `/ip-legal:cease-desist` skill, that exposure depends on who receives the letter. For this reason the skill holds back drafting until the user has reviewed research on the recipient and confirmed that they "still want to pick this fight". The rule covers all recipients, whether or not they appear large. It is send mode's Step 5.5, counterparty diligence.